**Working with GA4, Search Console, Tag Manager and Merchant Center in Claude**

Reporting on Google Analytics 4 (GA4), Search Console, Tag Manager and Merchant Center from Claude, and managing those services there, is part of what one Claude marketplace plugin says it offers. The same plugin also handles ad platforms such as Microsoft Advertising, LinkedIn Ads and Apple Ads, so these four services sit next to the ad accounts in its stated scope. The plugin is OG Ads Manager.